**With Claude Managed Agents, I planned to create a fresh agent per run and pass the model and system prompt when starting the session. Is that the right pattern?**

No, on both points. Claude Managed Agents (beta) requires a flow of Agent (once) → Session (every run). The agent is the persistent config: you create it a single time and afterwards point to it by its ID. A session is what you start for each run. The `model`, `system`, and `tools` settings belong to the agent and are never placed on the session. Move those three into the agent, keep its ID, and start only a new session per run. Running `/claude-api managed-agents-onboard` in Claude Code covers this flow as well.